An estimator at a machine shop is asked by the owner why a bracket job came out at the price it did. She wonders whether the plant's labor and overhead figures, being confidential, will be locked away where she cannot check the arithmetic.

In Claude for Manufacturing, a plugin in Anthropic's claude-plugins-official GitHub repository, they are not. Commercial rates such as the labor rate and the burden (overhead) rate are used and displayed on internal artifacts rather than hidden. The plugin's `quote-build` skill is worth having because an estimator can see and defend the cost basis, and a burden rate has to be multiplied by hours and then shown. A write-only rate would break the skill. So she can read the multiplied-out rates on the internal cost-basis sheet, while the same values stay out of anything customer-facing.